**Q: Did Advolve actually test other models before it settled on Claude?**

It did. Anthropic's case study says Advolve, a digital marketing automation company, evaluated multiple AI models before choosing Claude. Co-founder João Sobreira described the main challenge as creating a complex system that connects multiple software, platforms and data inputs. For that, he said, Advolve needed robust validation mechanisms, reliable code generation support and the ability to generate effective creative texts for copywriting. His verdict was that "Claude consistently outperformed alternatives in our LLM evaluator testing." That comparison is Advolve's own testing as Sobreira reported it, and the case study names neither the alternatives nor the Claude model version.